The Claude Code analytics dashboard and its Value tab are among the tools that Anthropic suggested organizations use to test the assumptions of the IDC Business Value Solution Brief for Claude Code against their own numbers. In its December 3, 2026 article on that Anthropic-sponsored study, Anthropic also named contribution metrics, which it described as in beta, and smart reports, for eligible Claude Enterprise customers.